A possibly leaked TLS key or tunnel credential means shutting things down first: Compose deployments use `docker compose down --timeout 0`, and Helm deployments use `helm uninstall`. The affected MCP servers then come out of Claude through Organization Settings → Connectors, the tunnel is archived through the API, and Anthropic is contacted to investigate. Recovery uses a newly provisioned tunnel and rotated OAuth tokens on the MCP servers, and service resumes only after the logs have been reviewed. This sequence, which also covers suspected compromise elsewhere in the system, is the breach response for MCP Tunnels, a private-beta feature.